**Safety measurements in the clinical-trial-protocol skill**

The clinical-trial-protocol skill in Anthropic's life-sciences repository generates protocols for drug or device trials. Its Step 4, Clinical Protocol Operations and Statistics, writes Section 9.4, Statistical Analyses. Subsection 9.4.4 holds the safety analyses, and six subsections follow it in order: 9.4.5 Baseline Descriptive Statistics, 9.4.6 Planned Interim Analyses, 9.4.7 Sub-Group Analyses, 9.4.8 Tabulation of Individual Participant Data, 9.4.9 Exploratory Analyses and 9.4.10 Missing Data Handling.

Within the safety analyses, vital signs are summarized in three ways. Each time point receives a mean and standard deviation (SD). Change from baseline is reported as a mean change with a 95% confidence interval (CI). Outliers are counted as the frequency of values outside normal ranges, and the skill offers systolic blood pressure (SBP) >180 mmHg and heart rate (HR) >120 bpm as example thresholds.

ECG and cardiac assessments are included only where applicable. The QTc interval, the corrected QT interval on an electrocardiogram, is described by mean, SD and change from baseline, together with how often QTc is >480 ms or increases by >60 ms. Left ventricular ejection fraction (LVEF) gets the same three summaries, along with the frequency of an LVEF decline >10% or an LVEF <50%.

Device trials add a block on device-related complications. The protocol covers the frequency and type of device malfunctions, device-related infections and the need to remove or revise the device. Where rates for a predicate device are available, the results are compared against them.